**Smoke test script: ask Claude something and echo it**

*SDK installed, key exported. Give me the shortest sane PHP to prove it works end to end.*

With Anthropic's PHP SDK, send one message to Claude Opus 5.6 and loop over the reply:

```php
use Anthropic\Client;

$client = new Client();

$message = $client->messages->create(
    model: 'claude-opus-5-6',
    maxTokens: 16000,
    messages: [
        ['role' => 'user', 'content' => 'What is the capital of France?'],
    ],
);

foreach ($message->content as $block) {
    if ($block->type === 'text') {
        echo $block->text;
    }
}
```

The reply's `content` is an array of blocks that aren't all text, so the `if` skips any block of another type. As written, the loop prints every text block. Add `break;` right after the `echo` to stop at the first one.